**Anthropic's Bug Bounty Program Guidelines**

Anthropic's Bug Bounty Program Guidelines are defined on the company's HackerOne program page, https://hackerone.com/anthropic. That location is given in the security policy of anthropics/k12-teacher-skills, the GitHub repository with the agent skills for Claude for Teachers, under the heading "Anthropic Bug Bounty". HackerOne is also where Anthropic's security program is managed, according to the same policy.